**Reading the `message` to choose between updating and creating**

An attach error whose `message` states that the workspace can't move to your own storage means you should stop updating that workspace and create a new one with the Google Cloud Storage bucket attached at creation. The new workspace runs on Enterprise Frontier Safeguards (EFS, a Claude Platform beta) whether or not your organization has a Legacy Zero Data Retention (ZDR) arrangement. Without such a failure, the Admin API attach is itself what shifts a Legacy ZDR workspace over to EFS.